**Do I need a different SDK if we run Claude Managed Agents on our own server?**

*We have an app built on Anthropic's hosted Claude Managed Agents service. If we go self-hosted, are we rewriting the client? And where do we sign up?*

You can keep your SDK. A self-hosted Claude Managed Agents server exposes the same routes, the same event stream, and the same error format as the hosted service, so the SDK works against either one. The two still differ in features: some hosted features are missing on a self-hosted server, some behave differently, and some need a server setting first. Check your application against those differences before you move it.

To request access to self-hosted Claude Managed Agents, contact your Anthropic account team.